**What `input_examples` accepts on the Claude API**

The `input_examples` field takes an array of example input objects and sits in a Claude Messages API tool definition. Every object in the array must be valid against that tool's `input_schema`, the JSON Schema for its parameters. Consider it for complex tools with nested objects, optional parameters or format-sensitive inputs. For a `get_weather` tool with a required `location` string and an optional `unit` of `celsius` or `fahrenheit`, the field could be:

```json
{
  "input_examples": [
    { "location": "San Francisco, CA", "unit": "fahrenheit" },
    { "location": "San Francisco, CA" }
  ]
}
```